**The Claude for Legal Company Profile template**

`references/company-profile-template.md` is a file in Anthropic's `claude-for-legal` GitHub repository, a collection of reference agents, skills and data connectors for legal work. It is the template for the Company Profile, a single description of a company or firm that every Claude for Legal plugin shares. The template states the division of labor in its opening line: "The first plugin you set up writes this; the rest read it." Whichever plugin a user configures first creates the profile, and the plugins set up afterward take their company facts from it.